**Briefing: what the Binder Gauntlet back-tests leave uncomputed, and why**

The developability half of `backtests.md`, part of the Binder Gauntlet guide in Anthropic's anthropics/life-sciences repository, calculates sequence and structure descriptors for public reference proteins. Several quantities that a developability group might expect are deliberately absent, for different reasons.

*Licence and terms.* Four dedicated aggregation and solubility predictors were not run: Aggrescan3D, NetSolP, CamSol and TANGO. A customer has to check their terms before submitting proprietary sequences. The terms of CamSol, a web server, exclude such sequences, and TANGO has an academic licence. A heuristic based on hydropathy over sequence windows substitutes for them until the user adds them to `TOOLS.md`, the file describing how each tool is called. T-cell epitope load, which NetMHCIIpan would supply under an academic licence, was also left out.

*Data rights.* No descriptor was calibrated against measured expression or solubility. Public datasets of laboratory-tested de novo designs exist, Proteinbase being one, and a customer with the right to use such a dataset could compute the calibration after checking its terms. None is reproduced on the page.

*Only partly computable.* Immunogenicity divides in two. T-cell epitope content and aggregation could be computed but were not. Impurities, route, target biology and pre-existing antibodies are decisive and cannot be computed.

*Not set by sequence.* Nothing pharmacokinetic is predicted, since for proteins of miniprotein size the format governs it. Left unmodified, a protein this small is filtered by the kidney within hours. Any half-life comes from an Fc, an albumin binder or a polymer.